A solo founder prototyping a Windows music-lesson app had pasted her Zoom keys into the desktop client to get a demo running. Now she wanted to know what a proper setup needs before a student can enter a call.

The Zoom plugin's Video SDK Windows preflight runbook, in anthropics/knowledge-work-plugins, lists three requirements under "Confirm Required Credentials." The Video SDK app credentials, the SDK Key and Secret, are stored server-side. The session JWT token is generated by the backend. The session fields `sessionName`, `userName` and role type are resolved before join.

For her app, that means moving the Key and Secret out of the client and onto a server, and having that server issue the token. These items matter for debugging too: the same runbook links a join that fails immediately to an invalid or expired token or a session field mismatch.